**Q: New to MCP here. What goes into a message when I want the other side to answer me?**

You send a `JSONRPCRequest`, which the Model Context Protocol (MCP) 2026-07-28 schema defines as a request that expects a response. Its shape is:

```ts
interface JSONRPCRequest {
  method: string;
  params?: { [key: string]: any };
  jsonrpc: "2.0";
  id: RequestId;
}
```

Three fields are required: `jsonrpc`, which is always the string `"2.0"`; `id`, which is a `RequestId`; and `method`, which is a string. The fourth field, `params`, is optional. When you include it, it is an object with string keys and values of any type. A request that has no parameters to pass can leave `params` out.